**Am I supposed to generate the `outcome_id` myself?** PHP SDK, first time using outcomes in Claude Managed Agents.

No, it comes back to you. To start an outcome in Managed Agents (beta), you send a `user.define_outcome` event containing the goal, the rubric a grader scores it against, and optionally an iteration limit:

```json
{
  "type": "user.define_outcome",
  "description": "Build a DCF model for Costco in .xlsx",
  "rubric": { "type": "file", "file_id": "file_01..." },
  "max_iterations": 5
}
```

The event is echoed on receipt with two additions, `outcome_id` and a `processed_at` timestamp. PHP names them `outcomeID` and `processedAt`. Java uses `outcomeId` and `processedAt`, while C# and Go use `OutcomeID` and `ProcessedAt`.